**Why the computer stays awake for a monthly Claude review**

Suppose a legal team keeps its billing guidelines in a folder on a computer and wants Claude Cowork to write a variance table there each month. For Claude to reach that folder during the run, the user leaves the machine powered on and awake, with the Claude desktop app open. This requirement covers a Claude scheduled task that relies on a folder on the user's computer.